**Q: A colleague told me that with Baton installed, a turn gets sent back if the work wasn't written down. Is that true, and what else would I notice day to day?**

Your colleague is right. The marketplace listing for Baton, a plugin that gives Claude Code persistent memory for long-running work, says that a turn which leaves the current session's work unrecorded is handed back. It describes two further effects of Baton's local hooks. A session opens on a board that shows what is whose move. And when a message names a task, that task's record is brought up. In Baton each task is a folder with a logbook, and these behaviours keep it so. They apply in Claude Code; the hooks do not load in a claude.ai chat.